A trademark that pairs a place name with a generic term, or that puts a place name on goods customers would assume come from there, gets flagged as primarily geographically descriptive or deceptive. One that implies a quality missing from the goods gets flagged as deceptive or deceptively misdescriptive, provided the quality would matter. Claude applies these two triggers during the knockout check, the test for intrinsic problems that precedes any database search, as set out by the `/ip-legal:clearance` skill in Anthropic's claude-for-legal GitHub repository.